To check whether a Claude apps gateway pod is alive, Kubernetes should send its liveness probe to `GET /healthz`. To decide whether the pod is ready, the readiness probe goes to `GET /readyz`. For incoming traffic, TLS ends at the Ingress in front of the gateway, and the gateway has to be told that Ingress's hostname. The option in `gateway.yaml` that holds this value is `listen.public_url`.